**We still have a research preview tunnel on Helm chart 2. If I point Argo CD at chart 3 by mistake, something will block it, won't it?**

Nothing will. With Argo CD, or when you apply the output of `helm template`, there is no safeguard that keeps chart 3 of the Claude Enterprise MCP tunnel from replacing a research preview install of chart 2. Deploying chart 3 over such an install is something you must not do. Before preparing a Helm upgrade, check the install you are naming against the list of earlier versions. A chart 2 tunnel, which shows the banner "This is a beta tunnel" in claude.ai, gets replaced by a new tunnel installed beside it.